Before sending a screenshot to Claude, an application should confirm that the image is in a supported format and within the size limits. Those values, plus resolution, token cost and sample code, are documented under Vision at `https://platform.claude.com/docs/en/build-with-claude/vision.md`. If the input is a PDF instead, a different page applies: capabilities, limits and examples for PDF handling are under PDF Support at `https://platform.claude.com/docs/en/build-with-claude/pdf-support.md`.